A film studio's shot-tracking app has so far served only members of its Claude Console organization. Freelance editors now need to log in too, and the app has never been approved by Anthropic.

For this OAuth app on Sign in with Claude, a beta service, the developer goes to **Who can link** on the **Settings** tab and picks whichever option is available. **Any Claude user** is offered when Anthropic has approved the app, and it requires the homepage to be on a proven domain, one whose control has been shown. **Test users only** is offered when it hasn't, which is the studio's case.

Opening the app can stop members from signing in until approval. So before saving, he adds up to 10 members under **Test users**, choosing those who need access most. After saving, he publishes the app for review.